**`authentication_error` or `user_profile_billing_not_authorized` on a disconnected customer's token**

401 `authentication_error` and 403 `user_profile_billing_not_authorized` are the two responses that a customer's access token can draw from the Claude API once their connection has ended. A connection, in Claude Platform linked billing (beta), ties a customer's Claude organization to one of your user profiles. Each request made with the ended connection's token can get either error, and there is no fixed order in which they appear.